**Q: Is it true that Scholar Sidekick can point me to a legal open-access copy of a paper?**

That is correct. The `checkOpenAccess` tool in Scholar Sidekick, an MCP plugin in the Claude marketplace, returns two things for a citation. The first is the open-access (OA) status of the work. The second is the best legal URL for it, which is either a landing page or a PDF. Both come from Unpaywall.

Keep in mind that the URL may lead to a landing page and not directly to a PDF file. `checkOpenAccess` is also one of the plugin's three single-citation checks, along with `checkRetraction` and `verifyCitation`, so it handles one citation at a time.